**Does continuing a helper need the teams feature?**

An administrator named Ingrid has not enabled agent teams in Claude Code for her developers. One of them asks whether that prevents Claude from sending more instructions to a subagent (an assistant with its own context window) that has finished a task.

It doesn't. Claude resumes a subagent with the `SendMessage` tool, putting the agent's ID or name in the `to` field. `SendMessage` works without agent teams being enabled. Only structured team-protocol messages, such as `shutdown_request` and `plan_approval_response`, require agent teams.

The developer simply asks in plain language, for example "Resume that subagent and have it check the remaining endpoints," and Claude makes the `SendMessage` call. Ingrid can leave her configuration as it is unless her developers need those structured team-protocol messages.